Replacing a founder's attention with agentic workflows is the purpose of the operating system that Anthropic describes for startups at the Launch stage, one of four lifecycle stages alongside Idea, MVP, and Scale. Founders can find this Launch-stage operating system in Anthropic's 2026 guide "The founder's playbook: Building an AI-native startup."